**Q: New contributor here. What makes a good error message in anthropic-sdk-rust? Also, I was going to branch on the message string to detect one particular failure. That's fine inside the library, isn't it?**

It isn't. The repository's CLAUDE.md contributor guide says never to tell failures apart by matching the text of an error, because that text changes without notice. A failure worth handling separately should have a type or value to match on.

As for the wording, the guide requires error text to be actionable. The message names three things: the option, where its value came from, and the fix. Each failed check has its own message, and that message contains the actual value, unless the value is a secret.